**Using Claude's thinking in a HIPAA-enabled organization**

An organization with HIPAA readiness can use `thinking` and adaptive thinking in the Claude Messages API, and both also qualify for Legacy zero data retention (ZDR) and Enterprise Frontier Safeguards ZDR, which is in beta. One beta header has to stay out of its requests: `thinking-display-titles-2026-12-01` produces a 400 error for such an organization. That header belongs to thinking titles (`display: "titles"`), a feature marked "Yes" for ZDR and "No" for HIPAA.